`thinking.block_binding` is the beta Claude API field used to handle thinking blocks bound to a different conversation, and it requires the `thinking-binding-controls-2026-08-01` beta header. On two models, Claude Sonnet 5.5 and Claude Haiku 5.5, the field has an extra condition: it works only when the thinking type is adaptive.

```json
{
  "thinking": {
    "type": "adaptive",
    "block_binding": {"prefix_mismatch_behavior": "drop_block"}
  }
}
```